**The Advanced level and the course goals in the Bedrock Edition**

Anthropic's Prompt Engineering Interactive Tutorial - Bedrock Edition, part of the anthropics/courses repository on GitHub, states what a learner will be able to do after completing it. The learner should master the basic structure of a good prompt and understand Claude's strengths and weaknesses. The learner should also recognize common failure modes and learn what the course calls the '80/20' techniques to address them. The fourth goal is to build strong prompts from scratch for common use cases.

The numbered chapters end at the Advanced level, which includes two of them. Chapter 8 is titled Avoiding Hallucinations. Chapter 9, the last chapter, is titled Building Complex Prompts (Industry Use Cases), and the table of contents breaks it into five parts:

- Complex Prompts from Scratch - Chatbot
- Complex Prompts for Legal Services
- Exercise: Complex Prompts for Financial Services
- Exercise: Complex Prompts for Coding
- Congratulations & Next Steps

Chapter 9 thus touches four use cases. The chatbot and legal services parts come first, and the financial services and coding parts are labeled as exercises. The chatbot part uses the phrase "from scratch", the same wording that appears in the course's fourth goal.